**Reference: the tools of the IFTTT integration for Claude**

Fourteen tools make up the IFTTT integration offered in the Claude marketplace. Grouped by the subject of each name, they fall out as follows.

| Group | Tools |
|---|---|
| User | `get_user_info` |
| Services | `get_services`, `search_services`, `connect_service` |
| Triggers, actions and queries | `get_triggers`, `get_actions`, `get_queries` |
| Execution | `run_action`, `run_query` |
| Applets | `search_applets`, `get_applet`, `create_applet`, `enable_applet` |
| Location | `geocode` |

The Applet group has four members and the execution group has two. Applets are the IFTTT automations that the integration lets Claude create or update for a user.

These groups line up with what IFTTT's listing says the connection is for. It describes Claude running actions, querying data and managing the user's automations across 1,000+ services. The two execution tools correspond by name to the first two of those: `run_action` for actions and `run_query` for queries. Managing automations is where the four Applet tools come in, from finding one with `search_applets` to making one with `create_applet` and switching it on with `enable_applet`.

In the order they are listed, the full set reads: `get_user_info`, `get_services`, `search_services`, `get_triggers`, `get_actions`, `get_queries`, `run_action`, `run_query`, `search_applets`, `get_applet`, `create_applet`, `enable_applet`, `connect_service`, `geocode`.